**Avoiding accidental resets when updating Claude Tag settings**

Code that fills every unused field with `null` before an update will clear values that it meant to keep, sending the Slack channel or workspace back to what it inherits. To preserve a value, drop its key from the request entirely. Clearing works under separate rules for `reply_mode` and for a restricted runner pool. These semantics govern the `settings` object of the Claude Tag API, a beta that only Claude Enterprise organizations can use.